"Here is my bird photo: sparrow.png. What species is it?" That string was all a birdwatching app sent to Claude, so the request held a file name and no picture.

In the Claude API's Python SDK, a picture travels inside the user message. Instead of a plain string, `content` becomes a list of content blocks, which are typed pieces of a message. An image block holds the picture in its `source`, and a text block asks the question. Anthropic's documented examples put the image block first and the text block second.

```python
import anthropic

client = anthropic.Anthropic()
response = client.messages.create(
    model="claude-opus-5-6",
    max_tokens=16000,
    messages=[{
        "role": "user",
        "content": [
            {"type": "image",
             "source": {"type": "url", "url": "https://example.com/sparrow.png"}},
            {"type": "text", "text": "Which bird species is this?"}
        ]
    }]
)
```

The `source` here is a web address; base64-encoded image data is the other option.